**The `.claude` directory in Claude Code**

`.claude` is the directory where Claude Code configuration lives: instructions, settings, skills and subagents, among other things. It exists at two levels. A project has its own `.claude/` directory for project settings, rules, skills and subagents. The home directory holds `~/.claude/`, the global counterpart, and the configuration files there apply to you in every project on that machine.